**New here. Do I have to log in to every site again by hand in Cowork's browser?**

Not necessarily. The first time the built-in browser in Claude Cowork opens in Claude Desktop, you'll see an option reading "Stay signed in to your sites by importing cookies from your browser." Clicking the "Import cookies" button brings saved logins over from your own browser in one step.

It isn't all-or-nothing: import works site by site, so you pick which logins come across. Banking, email and single sign-on sites are left unchecked by default. Import is supported from Chrome, Edge and Firefox on macOS and from Firefox on Windows and Linux (beta), but not from Safari.